So that nobody has to save over yesterday's page, each site in Claude for Manufacturing gets a single Operations Command Center dashboard, made on the first run and updated on all runs afterward. It shows a 14 and 30 day trend. Finding it follows a fixed order: the URL stored on the Open work page's `## Dashboards` line, then an exact-title lookup, and creation only if both come up empty. The skill that follows this order is `morning-plant-pulse`.